**Under what conditions does Anthropic's Python loop block on `wait`?**

*Need the exact rule for async tools on the Messages API.*

It holds the wait call (leaves it unanswered) only when two things are true: `wait` is the only call in the response, and some async call is running. The hold lasts until a running call finishes or the time limit passes. The loop then answers the wait call and sends the late results in one message.

In the other cases, it answers at once:

- `wait` alone with nothing running gets an immediate answer.
- `wait` together with another tool call gets every call answered immediately, because holding would delay the other tool's first result.